**Worked example: one small request to a coding agent**

A developer asks a coding agent to add JSON schema validation to a project. Anthropic's enterprise guide to securing coding agents uses this request to show how agent speed affects security.

**What happens.** The agent finds a package, adds the latest version, and has working code in minutes. The guide warns that this speed can be a risk if agents aren't pointed in the right direction. Agents add both vetted and unvetted dependencies faster than manual processes, and any extension instructs the agent the moment it connects.

**Why volume matters.** The guide cites Salesforce, which reported 79% more pull requests merged per developer, along with 5% fewer total incidents, after standardizing on Claude Code across its engineering organization. It also cautions that vulnerabilities can ship unless checks scale with code volume.

**Who checks the code.** A provider that says "The model is trained to write secure code" has given a weak answer by the guide's standard. The good answer is automated security review with a person approving high-risk changes.

**Who sets the rules.** If the limits on the agent live in per-developer config files and an honor-system policy doc, the guide rates them as weak. It looks for managed settings with hard-deny rules that a local user can't override.

**If the agent is compromised.** An egress allowlist, which limits where outbound network traffic may go, does not close every path. According to the guide, a compromised agent can send data out through services the organization already allows. It differs from traditional malware because it can try multiple routes without the attacker defining them beforehand.